Every case in the eval for a bird-identification helper on the Claude API describes a European species, although the app has users elsewhere. The developer auditing this scored test set noticed that first and drafted it as the opening finding. She later found that the expected answers had been generated by one of the two models being compared.

Anthropic's eval health checklist orders audit findings by severity. A problem that adds noise or limits how far results generalise, without flipping any conclusion, ranks below one that makes the numbers actively misleading. Provided the narrow species range does not change which model wins, it only limits generality, so it moves further down. Expected answers derived from a model under comparison belong to the actively misleading group, so that finding opens the report. The coverage note stays in, after it.